**Q: While listing local sessions through the Compliance API, I hit `product_surface` values I don't recognize: `claude_science` and several starting with `office_agents`. What are they, and do they need a new key?**

They come from an August 26, 2026 change. The Compliance API's local session endpoints, which cover sessions on users' machines, started returning transcripts from two more products. `claude_science` marks a Claude Science session. Any value beginning with `office_agents` marks a Claude for Microsoft 365 session in Excel, PowerPoint, Word, or Outlook, so match on that prefix rather than on one exact string.

No new credential was introduced: these transcripts used your existing Compliance Access Key with the `read:compliance_user_data` scope. The addition was released in beta, for Claude Enterprise organizations.